**Taking `delete_repository` away from an agent**

To stop a Claude Managed Agents (beta) agent from using `delete_repository` while every other tool of the GitHub Model Context Protocol (MCP) server stays available, list just that tool in the toolset:

```json
{
  "type": "mcp_toolset",
  "mcp_server_name": "github",
  "configs": [{ "name": "delete_repository", "enabled": false }]
}
```

Further tools can be disabled by adding more entries of the same form. The pattern leaves out `default_config` and sets `enabled: false` on individual `configs` entries of the `mcp_toolset`.